Claude Sonnet 5.6 pricing matches that of its two closest Sonnet predecessors. The price per token is the same as on Claude Sonnet 5.5, and input and output prices are the same as on Claude Sonnet 5. Against the Haiku models the comparison differs: a token on Claude Sonnet 5.6 costs more than a token on Claude Haiku 5.5 or Claude Haiku 4.5.